Two Google Cloud projects back an airline's baggage-inquiry assistant: a sandbox and a production project. Setting up Claude Opus 5.6 went smoothly in the sandbox, but data sharing is blocked in production. The difference is that VPC Service Controls protects the production project.

On Claude Models on Google Cloud (Google managed), VPC Service Controls blocks data sharing by default. To allow it in a protected project, file a support case with Google Cloud.

The block matters because requests to Claude Opus 5.6 return a 403 error until data sharing is on, unless the project is approved to use the model with zero data retention. Whoever files the case should understand what is being requested: with data sharing on, Anthropic has access to prompts sent to Claude Opus 5.6 and to the model's responses.